Dana, a freelance translator, opens Claude Academy and is puzzled that it asks her to sign in and offers no form for choosing a new username and password. Claude Academy sits at its own web address, apart from Claude, so it uses a quick one-time authorization instead of its own accounts. She clicks "Sign in", gets sent to claude.ai, approves the request there, and lands back on Academy. Her identity on Academy simply is her Claude account, with no second profile to manage. Her brother, who has never used Claude, can't complete that step yet. He first has to create a Claude account at claude.ai, and then the same "Sign in" button works for him.